A veterinarian sees two identical charges from a supplier in last month's accounts. One may be a double entry, or she may really have ordered twice. She does not want software deciding for her. The close-month skill in Anthropic's small-business plugin leaves the decision with the owner. For any flagged item, such as an uncategorized transaction, a suspicious duplicate or a missing receipt, Claude is told not to auto-fix it but to show the gap, recommend the action and wait. For a suspected duplicate, Claude is told not to delete it without explicit confirmation and to show both records side by side. The veterinarian can compare the two charges and then confirm a deletion, keep both, or explicitly skip the item.